Claude Desktop apps don't necessarily go quiet the instant an administrator stops usage reporting. Each user's app stops at its next configuration check, and any counts still unsent at that point are thrown away rather than uploaded. The same change ends Anthropic's recording of Claude Code settings downloads, which track when Claude Code outside Claude Desktop fetched the organization's settings. All of this follows from switching off **Report desktop usage to this organization** under **Organization settings > Desktop 3P > Telemetry & updates** in the Enterprise Admin Console; previously stored data stays in place.